Upjohn warning documentation is the last item in each of the four sources checklist templates in the internal-investigation skill, part of the employment-legal plugin in Anthropic's claude-for-legal repository. It is item 11 in the HR, financial misconduct and executive misconduct templates and item 10 in the whistleblower template. The HR template spells out what the item involves:

```yaml
  - id: 11
    source: "Upjohn warning documentation — confirm interviews were preceded
             by Upjohn warnings and documented"
    status: open
    notes: ""
```